`authentication_error` with status `401` and the message `Authentication failed` is the opaque response a Workload Identity Federation (WIF) exchange for the Claude API can fail with. The response itself gives no cause. Find the deny reason on the Claude Console's authentication history page, `platform.claude.com/keys/workload-identity?tab=history`. For Google Cloud workloads, suspect a missing `email` claim first, as it is the most common Google-side cause; requesting the identity token with `format=full` adds the claim.